**Q: Our org only honors managed permission rules. Can I see which of my skills had their tool pre-approvals thrown out?**

Run `/status` in your Claude Code session. When your organization sets `allowManagedPermissionRulesOnly` in managed settings, Claude Code ignores the `allowed-tools` field of affected skills, and `/status` lists each skill whose `allowed-tools` it has ignored so far in that session.

For skills on that list, the tools they name go through the organization's managed rules and the normal permission prompt instead of being pre-approved. Project and personal skills are affected on Claude Code v2.1.282 or later.